`ugc-creative-variants`, a skill included in the Claude marketplace plugin UGC Video Ads Skills - Automations.app, designs controlled variations of user-generated content (UGC) ads. Its listing names what can vary: hooks, creative angles, proof, CTA (call to action), length or format. The skill does this while preserving production feasibility and experimental clarity.